Four sensitive values feed the self-hosted Claude Managed Agents server on Kubernetes, spread over three Secrets in the `cma-server` namespace. Your Claude API key goes in as `ANTHROPIC_API_KEY`, in the Secret `cma-server-upstream`. The PostgreSQL password goes in as `PGPASSWORD`, in `cma-server-db`. The remaining two are generated with different encodings: `openssl rand -hex 32` produces `CMA_SERVER__API_KEY`, while `openssl rand -base64 32` produces `CMA_STORE__CREDENTIALS_ENCRYPTION_KEY`. That pair is stored together in `cma-server-keys`.